**What does a contributor vouch for about originality in the Claude for Financial Advisors CLA?**

Section 5, Original Creation, of the Individual Contributor License Agreement (CLA) v2.2 for Anthropic's Claude for Financial Advisors project contains two representations. First, each contribution is the contributor's original creation. Second, submissions include complete details of any third-party license or other restriction associated with any part of the contributions, including but not limited to related patents and trademarks. That second representation covers restrictions of which the contributor is personally aware. For submissions on behalf of others, Section 5 points to section 7 of the same agreement.